For an automated job that administers a Claude Console organization, ask one question first: does the job's platform have an identity provider? A yes points to a token with the `org:admin` scope, and a no points to a Console Admin API key. Callers other than jobs sort just as simply. A person typing commands at a terminal is best matched with the token, while a tool that can be given nothing but a key needs the Console Admin API key.